**I set up a few skills and a plugin on my work desktop, then opened Claude Desktop on my laptop and none of it was there. Is sync broken? We're on the 3P deployment.**

Nothing is broken. In Claude Desktop on third-party (3P), the extensions that you add yourself are stored in your local data directory on the device where you added them, and they apply only to that device. This covers user-added plugins, skills and local MCP servers. To use the same ones on your laptop, add them there too. If a whole team needs them, an administrator can distribute plugins, with skills packaged inside, through the organization's plugin marketplace.